An operations lead at a recruiting agency remembers scrolling past a listing in the Claude marketplace that promised to tell her everything about the people she sells to and serves. She cannot recall which product it was, only the gist of the line under its name.

That line belongs to Day AI. Its listing on claude.com carries the tagline "Know everything about your prospects & customers with CRMx". Beneath the tagline, the listing describes Day AI as an AI-Native CRM that transforms emails, chats and meetings into richly-structured CRM data, and it offers a Connector that gives Claude direct access to that customer data. The tagline is Day AI's own wording for its product, and the page is at claude.com/marketplace/plugins/day-ai.